Blocks typed `code_execution_tool_result` contain code execution output in Claude API responses. One becomes possible whenever another tool in the request has code execution listed in its `allowed_callers`. That listing is the default for `web_search_20260209` and later web search versions, so a parser for a request with the following definition should handle the block type.

```json
{ "type": "web_search_20260318", "name": "web_search" }
```